**`ask` rule for `REPL`**

An `ask` rule for `REPL`, the tool that runs Claude's JavaScript in Claude Code's experimental Code Mode, lets you read and approve code before it starts. Save it in `~/.claude/settings.json`:

```json
{
  "permissions": {
    "ask": ["REPL"]
  }
}
```

The prompt doesn't include the code. Press `Ctrl+O`, expand the **Code** row, then press `Ctrl+O` again to return. That view doesn't show a subagent's code from the main conversation. Approving in auto mode starts the code even when the classifier would have blocked it, and its project edits and read-only commands run without a prompt.